**Why `user`, `project`, `org`, `temporary` and `oauth` compile but don't appear in the TypeScript Agent SDK**

Code that compares the init message's `apiKeySource` against `"user"`, `"project"`, `"org"`, `"temporary"` or `"oauth"` still passes the compiler, because those five strings were kept for compatibility with older code. Claude Code reports none of them, so such a comparison won't match. The values to check are `ANTHROPIC_API_KEY`, `apiKeyHelper`, `/login managed key` and `none`. Agent SDK v0.3.234 and later include these four in the TypeScript type, which is named `ApiKeySource`.